**The `claude-api` skill: an overview**

An Agent Skill is a package of reference material that Claude can load when a task calls for it. The `claude-api` skill is an open-source example. It supplies Claude with up-to-date API reference material, SDK documentation and best practices for building applications on two Anthropic surfaces.

The first surface is the Messages API, the primary way to work with Claude programmatically. It handles single requests, streaming chat, tool use, batch processing, prompt caching, structured outputs and custom agent loops.

The second surface is Claude Managed Agents, which is in beta. Anthropic hosts it, and it runs server-managed stateful agents. Tool execution is hosted by Anthropic, agent configs persist, and each session gets a sandbox of its own.

Both surfaces are covered in the same eight languages: Python, TypeScript, C#, Go, Java, PHP, Ruby and cURL.

Eight languages across two surfaces amount to a lot of material, so the skill relies on progressive disclosure to keep context efficient. Instead of loading everything at once, Claude loads only what is relevant along three dimensions:

1. The language of the project
2. The surface in use, either the Messages API or Managed Agents
3. The task at hand, such as tool use, streaming or batches

A Go developer building a batch job on the Messages API therefore gets material matched to that language, surface and task.

Developers can obtain the skill in two ways. Claude Code includes it as a bundled skill. It is also published in the open-source Anthropic skills repository at github.com/anthropics/skills, and from there it installs into any environment that supports Agent Skills.